HTML and SVG are the technologies behind the visuals that appear inside a Claude chat. Any diagram, chart, or interactive visual built there with the feature called Custom visuals in chat, which is in beta on Claude web and desktop, is produced with them. Being made this way is what lets a person interact with the visual and have Claude change it as the discussion continues.